**Three environments, three rules**

A parking-reservation app runs development, staging and production workers in separate EKS namespaces. To save time, an engineer suggests one broad pattern letting all of them reach the Claude API.

Under Workload Identity Federation (WIF), a federation rule's `match` block determines which AWS workload tokens are accepted, and it should be the narrowest that fits the use case. Stretching one prefix across environments works against that. Create a distinct rule for each of production, staging and development, pinned to its own subject. The staging rule would use:

```json
"match": {
  "subject_prefix": "system:serviceaccount:staging:inference-worker",
  "audience": "https://api.anthropic.com"
}
```

Production and development get their own exact `system:serviceaccount:<namespace>:<name>` values, with no `*`. The same approach applies to workloads identified by IAM role: one rule per environment, each pinning its full role ARN.